After comparing dozens of setups for a language tutoring chatbot on the Claude API, a developer has picked her winners. She is about to paste into her report the timings from the run in which they won.

A measured latency search, which weighs many changes on an eval, reports a different set of numbers. It closes with a final re-run: a fresh full pass, meaning a run over the eval with the configurations interleaved on the same tasks. The pass includes each chosen result, up to two of the configurations tied with it, and the baseline, which is the current setup. Where tasks were set aside earlier, the re-run uses those tasks.

She had set tasks aside, so she runs both results, up to two ties for each and the baseline on them. The numbers from that fresh pass go in the report.